**Q: Our org uses `constraints/iam.allowedPolicyMemberDomains`. Can't I just paste Anthropic's EFS service accounts into it?**

You can't, because that constraint lists only whole organizations. For customer-owned storage on Google Cloud in Enterprise Frontier Safeguards (EFS, in beta), pick one of two routes.

The first is to enforce `constraints/iam.managed.allowedPolicyMembers` on the bucket's project, listing your own organization plus the required accounts (Anthropic's seven service accounts and the project's Cloud Storage service agent). After that, override `constraints/iam.allowedPolicyMemberDomains`.

The second, called forcing account access, is to remove the constraint from the project, apply the Terraform setup file, and restore the constraint. With this route you repeat the remove-and-restore cycle at any later apply that adds or replaces a grant.